`user_profile_id` is an argument that the Python SDK accepts on `client.messages.create`, next to `model`, `max_tokens` and `messages`. Its value is the ID of a user profile, the record that represents one end customer on the Claude API. Supplying it attributes that Messages request to the customer, so a safety enforcement action can apply to that customer instead of the whole organization. In this call, `client` is the SDK client and `profile` is a previously created user profile:

```python
message = client.messages.create(
    model="claude-opus-5-6",
    max_tokens=16000,
    messages=[{"role": "user", "content": "Hello"}],
    user_profile_id=profile.id,
)
```